A developer-tools startup ships a coding helper that works in customers' projects. The product rule is that a person confirms every action, and the developer doesn't want to list each tool one at a time and risk missing one.

Claude Managed Agents (beta) can apply one permission policy, the setting that controls which tool calls can run, to every tool in the agent toolset. Set `default_config.permission_policy` on the `agent_toolset_20260401` entry. In Python:

```python
agent = client.beta.agents.create(
    name="Coding Assistant",
    model="claude-opus-5-6",
    tools=[
        {
            "type": "agent_toolset_20260401",
            "default_config": {
                "permission_policy": {"type": "always_ask"},
            },
        },
    ],
)
```

With `always_ask`, each call to any tool in that toolset waits for approval. The field is spelled `defaultConfig.permissionPolicy` in Java and PHP, and `DefaultConfig.PermissionPolicy` in C# and Go.